A business school lecturer is preparing a class on what gives a new software company an edge now that AI writes much of the code. Anthropic's November 2025 article "How three YC startups built their companies with Claude Code" closes with a view she can cite. It says three traditional barriers to building software are giving way: technical expertise, team size and development time. In their place it names new competitive advantages, which are clear thinking, structured problem decomposition and the ability to collaborate effectively with AI. The conclusion rests on three cases. HumanLayer pivoted and scaled while codifying context engineering practices. Ambral is tackling customer success at massive scale with a lean founding team. Vulcan Technologies won government contracts as non-engineers.